Fatima, a contractor automating setup for a publishing client, has two tasks on her ticket: print an inventory of the client's federated access policies in its Claude organization, and add one more. She wonders whether these need two separate URLs.

One URL is enough. The Claude API calls these objects federation rules, and its beta organization reference puts both operations on the same path. Create Federation Rule is a **POST**, and List Federation Rules is a **GET**:

```
POST /v1/organizations/federation_rules
GET  /v1/organizations/federation_rules
```

Her script can keep the path as a constant and switch only the method. The credential is also shared: both calls require an OAuth access token with the `org:admin` scope, and neither accepts an Admin API key. Fatima can obtain the token with `ant auth login --scope org:admin` or from a workload identity federation rule.